**Q: How does the law-student study plan know how my practice sessions went? Do I have to type my scores in somewhere?**

The skill that ran the session records it. In the law-student plugin of Anthropic's claude-for-legal GitHub repository, the plan lives in a file called `study-plan.yaml`, which contains a list named `session_history`. When you finish a session through bar-prep-questions, flashcards, drill or irac, that skill appends an entry to the list. The study-plan skill treats `session_history` as its evidence and adapts the plan from it, so the schedule reflects the sessions you completed rather than only the inputs you gave at the start. A newly written plan begins with the list empty:

```yaml
session_history: []  # appended by bar-prep, flashcards, drill, irac as sessions complete
```